An office manager at an architecture firm keeps a short inventory of every add-on the staff use with Claude. A colleague has asked for one that makes scanned drawings' notes and old contracts searchable, and the manager wants to record exactly which tools it brings.

The add-on is GetSearchablePDF, a connector in the Claude marketplace that adds a text layer to scanned PDFs and to PNG and JPEG images. Its listing names five tools:

- `searchable_pdf_convert`
- `searchable_pdf_pages_left`
- `searchable_pdf_prepare_upload`
- `searchable_pdf_redo_with_ocr`
- `searchable_pdf_status`

All five begin with the prefix `searchable_pdf_`, which makes them easy to group in the inventory. For everyday use, the listing's instruction to staff is simpler than the tool list: attach a PDF and ask Claude to make it searchable.